# A Minimal Zoom Rivet Bootstrap for Team Chat

Anthropic's knowledge-work-plugins repository on GitHub has a partner-built folder that contains the Zoom plugin, a Claude plugin for planning, building and debugging Zoom integrations. The plugin's rivet-sdk skill includes an example titled "Getting Started Pattern (Single Module)". It shows a minimal Zoom Rivet bootstrap for Team Chat that supports OAuth installation.

The program has one dependency line. It imports `TeamChatClient` from `@zoom/rivet/teamchat`, and everything else runs inside an async immediately invoked function, meaning an async function that is called at the point where it is defined.

```javascript
import { TeamChatClient } from "@zoom/rivet/teamchat";

(async () => {
  const teamchatClient = new TeamChatClient({
    clientId: process.env.RIVET_CLIENT_ID,
    clientSecret: process.env.RIVET_CLIENT_SECRET,
    webhooksSecretToken: process.env.RIVET_WEBHOOK_SECRET_TOKEN,
    installerOptions: {
      redirectUri: process.env.RIVET_REDIRECT_URI,
      stateStore: process.env.RIVET_STATE_STORE_SECRET,
    },
    port: Number(process.env.RIVET_PORT || 8080),
  });

  teamchatClient.webEventConsumer.event("chat_message.sent", ({ payload }) => {
    console.log("event", payload);
  });

  const server = await teamchatClient.start();
  console.log("rivet server", server.address());
})();
```

Five options go into the constructor: `clientId`, `clientSecret`, `webhooksSecretToken`, `installerOptions` and `port`. The first three are filled from the environment variables `RIVET_CLIENT_ID`, `RIVET_CLIENT_SECRET` and `RIVET_WEBHOOK_SECRET_TOKEN`, in that order. The spelling of the third pair differs: the option name has the plural "webhooks", while the variable name has the singular "WEBHOOK".

The function proceeds in three stages. It first builds the client with `new TeamChatClient({...})`, then registers an event handler, and only after that starts the server. The start call is awaited, its result is stored in a constant named `server`, and the last line logs `server.address()` next to the label "rivet server".